**Q: We switched off the Organization Analytics connector in Claude for Government, so I assumed Ask Claude couldn't see usage reports anymore. It still answers usage questions. Why?**

Turning it off isn't enough. If the **Organization Analytics connector** setting is off but not locked, Ask Claude, the question panel in the admin portal, can still read usage and credit reports.

The reports are withheld only while the setting is both off and locked at the tenant level. In that state Claude isn't given usage or credit reports, though it can still tell that a limit has been reached. Check whether the setting is locked at the tenant level.